**What's the exact cosign command to verify a Claude Enterprise MCP tunnel release?**

With cosign 3 or later, run `cosign verify` for the signature and `cosign verify-attestation --type slsaprovenance1` for the provenance, on the Helm chart and both images. Replace the placeholders with the `sha256:` digests from the MCP tunnel releases page, and run this in bash or zsh:

```bash
(
  set -- \
    --certificate-identity-regexp '^https://github\.com/anthropics/(mcp-gateway|tunnel)/\.github/workflows/publish\.yml@refs/heads/main$' \
    --certificate-oidc-issuer https://token.actions.githubusercontent.com
  for REF in \
    us-docker.pkg.dev/anthropic-public-registry/charts/tunnel@<chart-digest> \
    us-docker.pkg.dev/anthropic-public-registry/images/tunnel-gateway@<gateway-digest> \
    us-docker.pkg.dev/anthropic-public-registry/images/tunnel-client@<client-digest>
  do
    cosign verify "$@" "$REF" > /dev/null &&
      cosign verify-attestation --type slsaprovenance1 "$@" "$REF" > /dev/null &&
      echo "Verified $REF" || exit 1
  done
)
```

The script prints one `Verified` line for each artifact that passes both checks and stops at the first failure. Three lines mean that the release can be deployed by those digests.